Priya, a freelance designer, has spent a week sorting headlines, feature descriptions and customer quotes for a client into an Airtable table. Now she wants to build the client's landing page with Claude and wonders whether all of that copy has to be pasted in by hand.

With the Airtable connector for Claude, data stored in Airtable can serve as input to the work a user is doing in Claude. The connector's listing in the Claude marketplace gives almost exactly Priya's case as its example: "building a landing page using content you've organized in Airtable." The landing page is offered as one illustration of the broader idea, which is that Airtable data can feed a task under way in Claude. Priya adds the connector from the listing with "Add to Claude", then asks for the page to be built from the content in her table.